An analytics engineer at a streaming-music company does most of her daily work in dbt, while a neighboring team runs Apache Airflow. That team proposes adopting a Claude add-on for their pipelines, and she asks whether it has any connection to the tool she uses.

It does, if the add-on is Astronomer Data Agents. The plugin's listing in the Claude marketplace states that it "integrates with dbt via Cosmos for analytics engineering workflows". Cosmos is therefore the route by which the plugin connects to dbt, and analytics engineering, her own field, is the stated purpose of that integration.

The dbt link is one part of a wider toolkit for Apache Airflow and Astronomer. The same listing also names upstream and downstream data lineage tracing, table profiling with data quality scoring, and support for 25+ warehouse backends including Snowflake, BigQuery, and PostgreSQL.